Claude Managed Agents reports a refusal through the session's idle event. When a safety classifier declines a request, the agent's turn stops and the session becomes idle. Two fields on that idle event can carry the signal, `stop_reason` and `stop_details`. If either one has the type `refusal`, the app should count the turn as refused.